At a coworking network, Omar maintains the member video rooms. Mac and iPhone users get in without trouble, yet the Android app keeps getting turned away with an authentication failure, even though all three ask the same server for their join token.

The failure diagnostics in the Zoom plugin's Video SDK Token Contract Test Spec describe this case: `join failed/auth` on one platform only. The spec's advice is to compare claim payload handling and SDK version differences. Claims are the statements carried inside the token, so Omar looks at how the Android client handles that payload next to the working clients. He also lines up the Zoom Video SDK version each app uses. All platforms share one backend token contract under the spec, and the diagnostic sends Omar to compare the platforms on those two points.